When plugin authors publish their own catalog for Claude Code, they usually do it through a GitHub repository. What turns the repository into a catalog is one JSON file under the repository root, at the path `.claude-plugin/marketplace.json`. A repository set up this way by someone other than Anthropic is a third-party marketplace. Read "Plugin security and trust" in the Claude Code docs before adding it, because Anthropic reviews none of them.